A junior contracts analyst is handed a first assessment of a subpoena. It rates one objection as strong and calls certain emails privileged, and both statements carry a bracketed flag. He asks whether he can clear those flags himself.

The assessment came from the Litigation Counsel Plugin (litigation-legal) in Anthropic's claude-for-legal repository, and the flag looks like this:

```
[SME VERIFY: specific judgment call]
```

It marks a judgment, such as a merit read, significance tag, objection strength or privilege status, that requires subject-matter expert review. Here SME means a licensed attorney qualified in the relevant jurisdiction or area. The analyst, who is not a lawyer, passes the flagged items to such an attorney. He should expect to see many of these flags: the plugin's README says the marker is used liberally and that "anything judgment-heavy should carry this."